**What the email-agent demo records about each action run**

When a user clicks an action button in the Claude Agent SDK's email-agent demo (anthropics/claude-agent-sdk-demos), the Actions Specification (v2) captures when it ran in `timestamp` (for example "2025-01-06T10:30:45.123Z") and how long it took in `duration`. The clicked action, its template and the session appear as `instanceId`, `templateId` and `sessionId`. The outcome goes in `result`, with `success`, `message` and `data`, while `error` is null in the example of a successful send. Inputs are stored too, in `params`:

```json
"params": {
  "to": "vendor@acme.com",
  "subject": "Payment Reminder",
  "body": "..."
}
```

Together these fields make up one action execution log entry.